**Claude Approvals: questions from contributors**

*Why does my pull request have no Claude Approvals check?*
Claude Approvals adds its check only to pull requests that it evaluates, so a pull request can have none. Being a draft is one possible reason.

*GitHub marks the check "Action required". What does that tell me?*
That is how the check looks when Approvals is waiting for a person: GitHub places it among the pending checks with the mark **Action required**. This holds outside observe mode. In observe mode, the check ends neutral, which GitHub counts as passing, and its title starts with **(observe mode)**. Read the title, the text beside the check's name, to learn what the person has to do.

*The title says "Claude's approval still stands; dismiss it". Why must I do that?*
GitHub didn't let Approvals dismiss Claude's review, so the job falls to a person. Dismiss the review yourself, or ask someone who may dismiss reviews on the branch.

*Can we make that title come up less often?*
Yes. Ask a repository admin to turn on **Dismiss stale pull request approvals when new commits are pushed** in GitHub.

*Does that setting affect my teammates' reviews?*
It does. On most pushes, GitHub then dismisses the earlier approvals of everyone, people included. A reviewer who approved before your latest push may have to approve again.